After refreshing the calculations in a shipping-cost workbook, a logistics coordinator wants to know whether anything broke and in which cells. The `recalc.py` script from the xlsx skill in the excel-demo of anthropics/claude-agent-sdk-demos answers in JSON of this shape:

```json
{
  "status": "success",           // or "errors_found"
  "total_errors": 0,              // Total error count
  "total_formulas": 42,           // Number of formulas in file
  "error_summary": {              // Only present if errors found
    "#REF!": {
      "count": 2,
      "locations": ["Sheet1!B5", "Sheet1!C10"]
    }
  }
}
```

`status` is either "success" or "errors_found". `total_errors` counts the errors and `total_formulas` counts the formulas in the file. `error_summary` appears only when errors are found; it is keyed by error type, and each type has a `count` and a list of `locations` such as "Sheet1!B5". When `status` is `errors_found`, the skill tells Claude to check `error_summary` for the types and locations, fix those errors, and recalculate again.